The audience setting of a Claude survey determines who is asked its in-product questions: all members of the organization, or one or more groups. Groups are the means of narrowing a survey to a specific department or team, so the admin selects the group matching the department they want to hear from. Clicking "Manage groups" opens the organization's group settings. Surveys are in beta for Enterprise plans.